Every `skver_...` version of a custom Agent Skill goes away when the Skill itself is removed from the Claude API. If you uploaded a Skill and then published six updates, removing it takes each of those versions too, including any version that a Messages API request pins by ID. The Python SDK call with this effect is `client.skills.delete`, given the Skill's `skill_id`:

```python
client = anthropic.Anthropic()
client.skills.delete(skill_id="skill_01AbCdEfGhIjKlMnOpQrStUv")
```